After two hundred tool calls debugging a restaurant ordering system, an agent on Claude Fable 5 sends the owner a report full of arrows, internal function details and a mention of "the earlier hypothesis" that she never saw. The developer wonders whether to add a second rewriting step.

A prompt change addresses this. In extended or agentic conversations, with many tool calls and a large working context, Claude Fable 5 can produce text that is hard to follow. It shows up as dense arrow-chain shorthand, deep implementation detail, references to thinking the user never saw, or overly technical phrasing. The mitigation is a communication-style addendum: extra prompt text describing how to write for the user. Such an addendum can open like this:

```text
Terse shorthand is fine between tool calls. Your final summary is different: it's for a reader who didn't see any of that.
```